**Before I write any code, could someone lay out the whole server-side sequence for letting people sign up with Claude from a connector?**

Claude's request is the authorization request that Claude sends your server to get access to the person's account. For each one, your authorization server works through these stages in order:

1. Save Claude's request.
2. Choose what happens first, based on the login state and `idp_hint=claude`.
3. Send your own sign-in request to `auth.claude.com`.
4. Sign the person in when they return.
5. Show your sign-up steps to a new account, if you have any.
6. Show your permission screen every time, with its protections in place.
7. Complete Claude's request.

Signing in with Claude is a Beta Service, so this behavior can change.